`CLAUDE_CODE_EVEN_MORE_DANGEROUSLY_SKIP_PERMISSIONS` (Claude Code v2.1.311 or later) has a limited scope. It lets removals run with no prompt only in `bypassPermissions` mode itself, and plan mode doesn't count. It covers only what the critical-path check, Claude Code's check on `rm` and `rmdir` targets such as your working directory, flags in the Bash and Monitor tools. Flagged commands include ones Claude Code can't fully parse, and these also run unprompted. Set it only in an isolated environment whose contents you can afford to lose.